**Q: Cyclical company. Which terminal value approach does Anthropic's initiating-coverage skill favor?**

The exit multiple method. The valuation reference for the initiating-coverage skill, part of the equity-research plugin in Anthropic's financial-services repository, offers two ways to set terminal value in a discounted cash flow analysis, and it describes this one as more appropriate for cyclical businesses:

```
Terminal Value = EBITDA(final year) × Exit Multiple
```

EBITDA is earnings before interest, taxes, depreciation and amortization, taken from the final projected year. The exit multiple is based on current trading comps, meaning the valuations of similar companies in the public markets. The alternative, the perpetuity growth method, is intended for a company that has reached stable, mature growth.